`kubectl exec` finds no pod, and a developer at a catering-menu service assumes that her agent's drafts are unreachable during a restore of self-hosted Claude Managed Agents on Kubernetes. A temporary pod can still read them. With `jq` installed and `$SANDBOX` set to the sandbox name, run:

```bash
kubectl -n cma get sandbox "$SANDBOX" -o json | jq --arg volume "workspace-$SANDBOX" '{
  apiVersion: "v1", kind: "Pod", metadata: {name: ("copy-" + $volume)},
  spec: (.spec.podTemplate.spec | {
    runtimeClassName, nodeSelector, tolerations, imagePullSecrets, securityContext,
    automountServiceAccountToken: false, restartPolicy: "Never", terminationGracePeriodSeconds: 1,
    containers: [.containers[] | select(.name == "worker") | {
      name: "copy", image, resources, securityContext, command: ["sleep", "3600"],
      volumeMounts: [.volumeMounts[] | select(.mountPath == "/workspace") | .readOnly = true]}],
    volumes: [{name: "workspace", persistentVolumeClaim: {claimName: $volume, readOnly: true}}]})}' \
  | kubectl -n cma create -f - &&
  kubectl -n cma wait "pod/copy-workspace-$SANDBOX" --for=condition=Ready --timeout=5m &&
  kubectl -n cma exec "copy-workspace-$SANDBOX" -- tar -C /workspace -cf - . > "$SANDBOX.tar"
kubectl -n cma delete pod "copy-workspace-$SANDBOX"
```

The pod, `copy-workspace-$SANDBOX`, borrows the `worker` container's image and idles on `sleep 3600`. It sets `automountServiceAccountToken: false` and mounts the PersistentVolumeClaim `workspace-$SANDBOX` read-only. The last line deletes it. Treat the agent-written archive as untrusted.